**Inference credentials in SSH remote sessions**

An SSH remote session in Claude Desktop on third-party (3P), 1.40609.0 or later, runs Claude Code on the SSH host. Where Claude Desktop passes a credential, that process holds the organization's inference credential for as long as it runs, even while Claude Desktop is closed. The same user account on the host can get it, and so can a root user. A credential that expires, meaning single sign-on or a credential helper that issues short-lived tokens, is preferable to a long-lived key. With AWS or Google sign-in on the host, the engine uses credentials kept there, also while Claude Desktop is closed, and those accounts can obtain them.